**How to find the review cases that await a response**

These steps use the beta Compliance API on the Claude platform.

1. **List the cases.** Call List Review Cases:

   ```
   GET /v1/compliance/review/cases
   ```

   The result spans all the organizations within reach of your API key. With `status` unset, it mixes open cases and closed cases.

2. **Narrow by status.** Set `status` to limit the list. The filter type, `BetaComplianceReviewCaseStatusFilter`, has two values. Use `"open"` for cases that Anthropic is waiting for a response to. Use `"closed"` for cases that Anthropic has stopped waiting on. To see what still needs an answer, choose `"open"`.

3. **Pick a sort field.** The list arrives newest first by default. The type `BetaComplianceReviewCaseOrderBy` names the field that the list is sorted by, and it also has two values. With `"created_at"`, cases are ordered by when Anthropic sent them. With `"updated_at"`, they are ordered by when each case last changed. The first suits a question about when cases arrived, and the second suits a question about which cases changed recently.

4. **Read one case.** Put the case's identifier in the path of Get Review Case:

   ```
   GET /v1/compliance/review/cases/{case_id}
   ```

   This call reads a single review case, where the list call returns many.